**Q: Hookify commands besides `/hookify` itself?**

Anthropic's hookify plugin has three helper commands alongside the main `/hookify` command, which creates rules.

```
/hookify:list
/hookify:configure
/hookify:help
```

`/hookify:list` lists all of your rules. `/hookify:configure` opens an interactive interface in which you enable or disable existing rules. `/hookify:help` shows help for the plugin. A rule here means a markdown file that defines patterns to watch for and the message shown on a match. To see which rules exist, run the list command, and to switch one of them on or off, run the configure command.